**Two voices at AppFolio: who said what about Claude**

Anthropic's case study of AppFolio, a real estate software company that uses Claude in its Realm-X generative AI solution, quotes two employees. One speaks mainly about the company's AI foundations and the other mainly about property managers, the product's users.

**Christfried Focke, Chief Scientist**

Focke gave the history of AppFolio's AI work. At the time of the case study, he said, the company had been investing in AI for over five years, and it had begun with traditional ML. Roughly three years before he spoke, AppFolio started investing in a platform approach meant to democratize AI across all of its product development teams.

He also explained the choice of Amazon Bedrock as the way to implement Claude. Security mattered greatly, he said, and so did quick model testing. By his account, Amazon Bedrock allows AppFolio to test new models on the day of their release, and the service has become "an essential part of our development process."

**Teddy Ho, Principal Product Manager**

Ho sized the problem: communications with residents, owners, and vendors take up to half of a property manager's workday.

He observed that not everyone is a great writer, and he relayed what users told AppFolio about its Claude-powered messaging. They said it helped them navigate challenging situations, especially when they were answering the same question for the twentieth time in a day and needed to maintain composure.

On how managers used the time they got back, Ho said AppFolio had seen "the full range of benefits," with teams finishing more important tasks and employees gaining better work-life balance.